**Android and iOS Compared: Upgrade Checks for the Zoom Meeting SDK React Native Wrapper**

An app built on the React Native wrapper of the Zoom Meeting SDK has an Android side and an iOS side, and the Zoom plugin's version drift guidance handles some upgrade checks per platform and others in common. The Zoom plugin is a partner-built Claude plugin in Anthropic's knowledge-work-plugins repository on GitHub.

| Check | Android | iOS |
|---|---|---|
| File to compare between versions | `RNZoomSDKModule.java` | `RNZoomSDK.m` |
| What to compare in it | Option mapping | Auth/join/start implementations |
| Position in the upgrade checklist | Step 2 | Step 3 |

Platform-specific flags are also handled per platform. The plugin says to validate them for Android and iOS separately.

Other checks are not assigned to a single platform. Step 1 of the upgrade checklist compares the API types in `src/native/ZoomSDK.ts` between versions, ahead of the two platform files. After an SDK version bump, the guidance calls for re-testing both the join flow and the host-start flow.

The checklist's final step names the two platforms together. It asks for the Android and iOS setup requirements to be re-validated from the docs, and it lists three kinds of requirement: permissions, min/target SDK, and pod/gradle notes. A team upgrading an app that ships on both platforms therefore reads three files, checks two sets of flags, exercises two meeting flows, and finishes with the documented setup requirements for Android and iOS.